A release engineer named Ingrid keeps a twelve-step deployment checklist in a notes app and copies it into Claude Code whenever she ships. She also has a page of API conventions that matters only for some tasks.

Skills fit both. In Claude Code, Skills give Claude domain expertise and reusable workflows, and each skill is a markdown file containing knowledge, workflows or instructions. Her checklist becomes a workflow invoked with `/deploy`, and the conventions become reference material that Claude can load automatically when relevant.

By default, descriptions load at session start and full content loads on use. Claude matches tasks against those descriptions, so vague or overlapping ones may cause it to load the wrong skill or miss a helpful one. Because deploying has side effects, Ingrid should set this on that skill so it runs only when she names it:

```yaml
disable-model-invocation: true
```